Cloud recording in the Zoom Video SDK for Web has two prerequisites, according to the recording guide in the partner-built Zoom plugin from Anthropic's knowledge-work-plugins repository. The first concerns the account: cloud recording must be enabled on the Zoom account. The second concerns the person: the user must hold recording privileges, which the guide says typically means a host or manager.